**Q: So far my C# chat loop only saves Claude's text into the history. Now that I've enabled the compaction beta, how should I append the assistant turn so I'm not throwing blocks away?**

Append the whole reply rather than only its text. A `BetaMessage` from `client.Beta.Messages.Create` can include thinking blocks and compaction blocks besides text. Response blocks (`BetaContentBlock`) can't be assigned to the request type (`BetaContentBlockParam`), so wrap each block's `Json` in a new `BetaContentBlockParam` and put the resulting list in a `BetaAssistantMessageParam`:

```csharp
using System.Linq;
using Anthropic.Models.Beta.Messages;

BetaMessage resp = await client.Beta.Messages.Create(betaParams);

messages.Add(new BetaAssistantMessageParam { Content = resp.Content.Select(b => new BetaContentBlockParam(b.Json)).ToList() });
```

Here `messages` is the history list that your requests send as `Messages`. Wrapping the JSON this way keeps thinking and compaction blocks intact for the next turn.